An esports organizer wants two views of the agent that drafts tournament brackets. One screen should show activity as it happens. A scheduled job should only check in now and then.

The Claude Managed Agents TypeScript SDK reads a session's events in two ways, both under `client.beta.sessions.events`. `stream` opens a live feed consumed with `for await`, which suits the screen. `list` fetches events on request, which suits polling from the scheduled job.

```typescript
// Live
const stream = await client.beta.sessions.events.stream(session.id);
for await (const event of stream) {
  console.log(event.type);
}

// Polling
const events = await client.beta.sessions.events.list(session.id);
for (const event of events.data) {
  console.log(`${event.type}: ${event.id}`);
}
```

The live option carries a warning: a stream can fail, or end without an error before the turn is over. The screen's code should reconnect until it reads the status that ends the turn.